**Our escalation contact changed. I'm assuming I can update that one thing in the Commercial Legal plugin without sitting through the whole setup interview again. Correct?**

That's right. The Commercial Legal plugin for Claude includes a component named customize, which gives guided customization of your commercial contracts practice profile. That profile is first written by the cold-start interview, which is run on first use of the plugin to learn your practice. With customize you can change one thing without re-running the whole cold-start interview. Escalation contacts are among the items it adjusts, and so are risk posture and playbook positions.